**Q: Say I add the CourtListener plugin to Claude. What can I actually do with it day to day? I'm trying to work out whether it's more than a search box.**

It does more than search. The Claude marketplace listing for the CourtListener plugin names four activities. You can search case law across U.S. federal and state courts. You can retrieve the full metadata for a case. You can extract legal citations and verify them against a canonical database. Finally, you can set up alerts for new opinions or for updates to a docket, which is the record of filings in a case. The plugin connects Claude to CourtListener, the Free Law Project's legal research platform.